"Building effective AI agents" is an Anthropic guide whose second chapter, "Common use cases and applications for AI agents," examines how organizations are deploying Claude-powered agents. The chapter covers coding, data analysis, customer support and operations, legal work and marketing, and it ends with a spotlight on financial services. Its stated reasoning is that real-world implementations reveal patterns that can guide a reader's strategic decisions and help identify the highest-impact opportunities inside an organization.